**Can Claude's sandbox handle Excel, Word, PowerPoint and PDF files out of the box?**

Yes. The Python environment of the Claude API's code execution tool comes with a set of file processing libraries already installed. For spreadsheets it has openpyxl, xlsxwriter and xlrd. Word and PowerPoint documents are served by python-docx and python-pptx. The PDF-related group is the largest: pypdf, pdfplumber, pypdfium2, pdf2image, pdfkit, tabula-py, reportlab[pycairo] and Img2pdf. The set also includes pillow and pyarrow.

These fifteen libraries need no setup on your side. Since the container has no internet access, Claude can't install an alternative at runtime, so ask for work that the pre-installed libraries can do.